Aisha teaches a coding bootcamp and shares a Claude Code plugin that builds on another author's plugin. She wants to state which releases work with her lessons, but she doesn't know what notation Claude Code expects or whether she can demand one exact release.

The `version` field of a dependency object in `.claude-plugin/plugin.json` takes a semantic-version range in node-semver syntax, such as `~2.1.0`, `^2.0`, `>=1.4`, or `=2.1.0`. The last form answers her question about an exact release:

```json
{ "name": "secrets-vault", "version": "=2.1.0" }
```

One condition lies outside her own repository. For a git-backed dependency, the constraint resolves against git tags on the repository that hosts the plugin, so Aisha needs to check that the dependency's maintainer tags releases before she relies on the range.